A theme-park operator enrolls the Claude Console organization behind its ride-downtime summarizer in Anthropic's added safeguards. That organization sits under a parent with two siblings. The developer notices activity being recorded, looks for an off switch, and asks whether the siblings are affected.

The recording comes from the Compliance API. It turns on and starts recording activity when the terms for Enterprise Frontier Safeguards (EFS), a beta on Claude Platform, are accepted. A customer can't turn it off themselves in a Claude Console organization that has EFS.

Its reach follows Verification Portal links. Other eligible organizations linked to the company's profile at portal.anthropic.com get it on acceptance, and an organization linked afterward can get it too. The parent relationship doesn't carry it: the Compliance API doesn't spread to the parent organization or to the other organizations under that parent.